**What actually happens when a Managed Agents working model calls its advisor? Does the turn end and restart?**

The turn doesn't end. In Claude Managed Agents (beta, `managed-agents-2026-04-01`), the advisor is a more capable model named in the agent's `multiagent` roster. When the working model calls it, the platform shows the advisor model the conversation up to that moment. The advisor's guidance goes back to the working model right at the point of the call, and sampling picks up from there. Seen from outside, the primary thread pauses, an advisor thread appears and disappears, and the primary thread carries on with the guidance folded in. You don't assemble the context or reinsert the answer yourself.